Of the four Zoom API operations on sub accounts, only getting a sub account's details has an `:admin` scope: it lists `account:read:sub_account:admin` next to `account:read:sub_account:master`. Listing, creating and disassociating sub accounts show `:master` scopes alone, namely `account:read:list_sub_accounts:master`, `account:write:sub_account:master` and `account:delete:sub_account:master`. This breakdown comes from granular-scopes.md, the granular OAuth scopes reference in the oauth skill of the partner-built Zoom plugin in Anthropic's knowledge-work-plugins repository.